Openings such as "Use this skill when you want to create X..." or "Load this skill when user asks..." are marked incorrect for a Claude Code plugin skill's frontmatter, since third person is required there. Anthropic's plugin-dev plugin states the rule in its skill-development skill and shows the accepted third-person wording for the `description` field:

```yaml
description: This skill should be used when the user asks to "create X", "configure Y"...
```